Deletion within 30-90 days of termination is the standard position to take when a Data Processing Agreement sets no deletion timeline, since personal data could otherwise be kept indefinitely. The agreement should also let the controller choose whether the processor deletes or returns all personal data at termination, and should have existing copies deleted except where the law requires retention. Both points are found in the DPA checklist of the compliance-check skill in Anthropic's legal plugin, whose assessments are meant to be reviewed by qualified legal professionals.